**Claude for Excel: pivot tables and charts**

Claude for Excel builds pivot tables and charts from plain-language requests and tells the user what stands out. An example prompt is: "Create a pivot table showing headcount by department and level, then add a stacked bar chart to visualize it." Claude builds the pivot table from the headcount data, adds the chart and surfaces insights, such as which job level has the most people and where they are concentrated. Claude for Excel is available on all paid plans.